The CLAUDE.md compliance agents of `/code-review`, the command of Anthropic's code-review plugin in anthropics/claude-plugins-official, are agents 1 and 2, both sonnet agents that audit changes against the repository's CLAUDE.md guideline files. Their scope is limited by this note: "When evaluating CLAUDE.md compliance for a file, you should only consider CLAUDE.md files that share a file path with the file or parents."